When a Zoom app needs its auth model and redirect flow decided, the Zoom Plugin in anthropics/knowledge-work-plugins covers that choice with the entry skill at `skills/setup-zoom-oauth/SKILL.md`. When the goal is instead to plan a Zoom MCP workflow that Claude will use, the matching entry skill in the same plugin is `skills/setup-zoom-mcp/SKILL.md`.